Minutes after his team created a new notification address for their Anthropic organization, Kwame, the on-call engineer, sees requests arriving that his receiving service has no way to check. He asks why traffic started before setup was finished.

This behavior is documented for `anthropic_beta_organization_webhook` in the Anthropic Terraform provider (public beta). An organization webhook endpoint is an HTTPS URL that receives a signed request, called a delivery, for each event it subscribes to. Deliveries can start as soon as the endpoint is created. The signing secret that the receiver needs for verification is not stored by Terraform, so the receiver cannot verify deliveries until that secret has been regenerated and stored. Kwame closes the gap by calling the API with the resource's `id` and storing the value returned:

```
POST /v1/organizations/webhooks/{webhook_endpoint_id}/regenerate_signing_secret
```